**`EngagementRecordingStatus` in the Zoom Contact Center API**

`EngagementRecordingStatus` polls the status of an engagement's recording. It is a GET under the Engagements tag, and its path uses the plural "recordings". It differs from `engagementRecordingControl`, the PUT under the Call Control tag that controls the recording and whose path uses the singular "recording". The partner-built Zoom plugin's reference in anthropics/knowledge-work-plugins lists both.

```
GET /contact_center/engagements/{engagementId}/recordings/status     EngagementRecordingStatus
PUT /contact_center/engagements/{engagementId}/recording/{command}   engagementRecordingControl
```